**Q: Does every platform offering EFS have to connect a bucket of its own?**

No. In the Claude Platform setup for offering Enterprise Frontier Safeguards (EFS), step 3 is connecting your bucket and step 4 is creating the workspace that has EFS on. A platform leaves out both when every one of its customers holds their own key and bucket.

The word "every" matters. The exemption covers only the case where all customers are on that path, so a platform with even one customer who doesn't hold their own key and bucket still works through steps 3 and 4. Steps 1 and 2, accepting the terms and checking access in the Claude Console, apply either way.